**How should I split up a skill that's getting long?**

*My Claude Code skill has loads of background material that only matters sometimes. What's the right structure?*

Use progressive disclosure, which means SKILL.md holds the essential instructions and detailed reference material goes in separate files. Link to each file from SKILL.md and say clearly when to load it, so Claude reads it only when needed.

For instance, an Agent Skill can have Claude open `architecture-guide.md` only when someone asks about system design. A question about where to add a component never loads that file. The context window then holds something like a table of contents instead of the whole document.

As a rule of thumb, keep SKILL.md under 500 lines, and consider splitting out reference files beyond that.